**When the wait is longer than the cache lives**

A prompt cache has a lifetime, and an async tool call on the Claude Messages API can take longer than that. If Claude is waiting on such a call, the cache is lost by the time the result comes. An application prevents this by acting ahead of expiry: it repeats the request that produced Claude's wait call, this time setting `max_tokens: 0`. The technique has an exception, as certain requests aren't allowed that setting.